A language school runs two kinds of Zoom session. In immersion classes, the live text should stay in one language throughout. In open conversation hours, participants move between languages and the text should follow them. The school's developer needs a setting for each.

Zoom RTMS transcription supports 36 languages, according to the media-types reference in the Zoom plugin for Claude, and two parameters control the behavior. `src_language` sets a fixed requested language. `enable_lid` toggles Language Identification, which is enabled by default.

To force a fixed language, set `src_language` and also set `enable_lid: false`. For the English immersion class, the transcript entry of the media configuration looks like this:

```javascript
transcript: {
  content_type: 5,  // TEXT
  src_language: 9,  // English
  enable_lid: false
}
```

For conversation hours, he leaves `enable_lid` enabled, which gives automatic language switching.